`enforced_spend_limit_reached` is an error code that the Claude API can return from `POST /v1/messages/count_tokens`, the endpoint that counts the tokens in a Message without creating it. The code comes with HTTP status 429, and it is delivered in the response body as the value of the `error.details.error_code` field.